**Worked example: one question put to Analytics Agent**

Suppose an analyst's team keeps its sales data in Snowflake, and the analyst wants to know last month's refund rate. The analyst uses Analytics Agent, a plugin from the Claude marketplace. This imagined case illustrates what the plugin's listing says about data sources, rules and queries.

**The data source.** Snowflake is one of two warehouses that the listing names, the other being Databricks. Had the sales data been in a different warehouse or database, Analytics Agent would still work with it, provided the analyst's AI tool could query that system. A CSV file or a SQLite file of the same data would also be usable.

**The rule.** A refund rate could be worked out in more than one way, for instance by counting orders or by summing amounts. Analytics Agent looks for the rule that the analyst's team already uses. The places it searches are the team's dashboards, its models and its SQL files.

**The consent point.** Past queries are another place where the team's rule might appear. Analytics Agent searches them only if the user agrees. If the analyst does not agree, the search covers the dashboards, models and SQL files without the past queries.

**The queries.** According to its marketplace listing, Analytics Agent only sends SELECT statements, the SQL statements that retrieve data. By that account, whatever it sends to Snowflake to obtain the refund rate takes the form of a SELECT.